**Q: Ran my Claude prompt once, output was perfect. Ship it?**

Shipping on one test is risky. A prompt that was tried a single time and declared good enough has a significant chance of breaking in production, and the trigger is users supplying inputs you did not expect.

Your one run shows that the prompt handled one input, which you chose yourself. It says little about the variety of things real users will send. If the application needs to be reliable, put the prompt through an evaluation pipeline first. That is automated testing that scores the prompt across a variety of inputs, and you can then revise it using those scores.